**Tool access versus OAuth scope access for a connector**

Access to a particular connector tool and eligibility for a particular OAuth scope are separate permissions of a role-based access control (RBAC) role, as listed by the Claude API's List RBAC Role Permissions endpoint, which only Claude Enterprise organizations can call. When a role may receive a named scope as tokens are minted for the connector, the entry has the action `grant` and the resource type `connector_scope`. When a role has access to a specific tool, the action is `use` or `always_allow` and the resource type is `connector_tool`.

```json
{
  "action": "grant",
  "resource": { "type": "connector_scope", "connector_id": "<connector ID>", "scope": "<scope>" },
  "type": "rbac_role_permission"
}
```